# Standing up a triage desk for Safety Cases

A triage desk notices new Safety Cases from Enterprise Frontier Safeguards (beta), which are Anthropic's requests to investigate messages, and passes them to reviewers. These steps set one up with a scheduled job.

**Step 1: locate the prefixes.** The Case bucket is the one selected under **Safety Case and Transcript storage**. On Amazon S3, the desk watches `review-cases/` and `review-notices/`, the second of which holds Safety Notice files. In a Google Cloud Storage bucket set up with the Terraform file from the Claude Console, every path starts with your Anthropic organization ID, giving `<organization ID>/review-cases/` and `<organization ID>/review-notices/`.

**Step 2: schedule the listing.** Call `ListObjectsV2` on Amazon S3, or the JSON API's `Objects: list` method on Google Cloud Storage, for both prefixes. Then alert on whatever is new. In Python, the comparison is a set difference over object keys:

```python
def keys_to_alert_on(this_run, last_run):
    return sorted(set(this_run) - set(last_run))
```

**Step 3: limit what triage staff can open.** Anthropic recommends splitting access by prefix so that people who triage alerts don't see prompts and responses. Triage staff read only the two prefixes above. Reading `transcripts/flagged/` and writing `review-responses/` belong to reviewers.

**Step 4: grant the Amazon S3 permissions.** For each prefix that a person reads, grant `s3:GetObject` on it, along with `s3:ListBucket` on the bucket and `kms:Decrypt` on the bucket's key. Narrow `s3:ListBucket` with an `s3:prefix` condition. That matters for reviewers as well, because the rest of `transcripts/` can contain requests that never become a Safety Case. Leave `s3:PutObject` on `review-responses/*` and `kms:GenerateDataKey` out of the triage role, since only a reviewer who writes responses needs them.